**Q: On vague tasks, Claude Fable 5 keeps listing options and reopening things I've already decided. What do I put in the prompt?**

That is overplanning, and you can address it with a short instruction for Claude Fable 5:

```text
When you have enough information to act, act. Do not re-derive facts already established in the conversation, re-litigate a decision the user has already made, or narrate options you will not pursue in user-facing messages. If you are weighing a choice, give a recommendation, not an exhaustive survey. This does not apply to thinking blocks.
```

The prompt asks the model to proceed once it knows enough and to recommend one choice. Its last sentence exempts thinking blocks, the model's reasoning, from these restrictions.